**Q: In the `/feature-dev` workflow, one agent reads through the repository from top to bottom before anything is designed. True?**

Not quite. Phase 2 of Anthropic's Feature Development Plugin, called Codebase Exploration, uses several agents at once. It launches 2-3 `code-explorer` agents, the plugin's specialized agents for exploring a codebase, and they run in parallel. Each one looks at a different aspect of the project, such as similar features, architecture or UI patterns. The goal of the phase is to understand the existing code and patterns that are relevant to the feature you asked for.